**Same tag value or no tag value: reading upgraded projects in tag reports**

In a report grouped by `tags.claude_project[cost_code]`, an upgraded project's usage can appear under a single value, or part of it can show no value at all. A single value means both the `claude_proj_` ID and the `chan_` ID carry the same tag, which lasts until one of them is changed. A missing value affects `chan_` usage that predates the first tag on that ID. In Claude Platform's beta Usage and Cost Analytics API (`analytics-usage-cost-2026-08-24`), the difference comes down to whether the upgrade copied the classic project's tags.